FHIR Developer, an agent skill for Claude Code, supplies Claude Code with specialized knowledge of HL7 FHIR R4. HL7 FHIR R4 is a standard for healthcare data exchange, and R4 is the version that the skill covers. With that knowledge, Claude Code can help connect healthcare systems faster and with fewer errors.